**Q: "Managed settings require approval" popped up in Claude Code on Claude for Government. Can users decline? And will it block our `claude -p` jobs?**

Users can choose **No**, but doing so exits Claude Code. The prompt appears when the organization's settings include items that Claude Code asks users to approve, a Telemetry endpoint being one example. It shows the first time those settings arrive and again whenever they change.

Your scripted jobs won't stop at it. Unattended runs such as `claude -p` apply the settings without prompting. The organization's Claude Code settings are set on the **Config** page of Claude for Government, where Claude Code is in early access, and Claude Code downloads them after a user signs in through the **Cloud gateway** screen.